**A deployment's firings create their own sessions**

A deployment in Claude Managed Agents is the object for jobs triggered by a schedule. It is made with `deployments.create()`, which takes `schedule` and `initial_events`. Every time the schedule fires, a session (one run of the agent) is created autonomously. For that reason a scheduled job skips the per-session kickoff entirely: the developer's application does not send `user.define_outcome` or `user.message` to start each run, as it would for a session that it launches itself.